**I run workplace operations and want to see the planning side of Robin (Workplace) at the tool level. What's there?**

The Robin (Workplace) integration for Claude lists planning tools including these:

```
graphql-mcp-server-create-stack-plan
graphql-mcp-server-add-stack-plan-variation
graphql-mcp-server-discard-stack-plan
graphql-mcp-server-create-allocation
graphql-mcp-server-create-building-draft
graphql-mcp-server-assign-people
graphql-mcp-server-get-draft-assignments
```

They serve the integration's two planning features. Stack planning covers how a building's desks divide across floors and departments, with saved plans that can hold alternative options. Scenario planning drafts seat assignments on a building's floor plan without touching the live plan. Both features are for workplace teams with Robin's planning permissions.